**Yarn project, needs Node 24. Must I bring my own version manager to a Managed Agents cloud sandbox?**

No. Both pieces are already in a Claude Managed Agents (beta) `cloud` sandbox. Yarn is one of four pre-installed JavaScript package managers, alongside npm, pnpm and Bun. Node.js comes in two versions: 22, which the plain `node` command runs by default, and 24, which you activate with a provided script:

```bash
source use-node-24
```

The switch applies to the current shell, so have the agent source the script in the same shell where it then runs the build. Without that step, `node` gives you Node.js 22. This toolset belongs to `cloud` environments; in a self-hosted sandbox, the Node.js setup is whatever your worker provides.